Claude Code v2.1.242 and v2.1.261 each changed how an unanswered streaming request, one that gets no response headers, is handled. Before v2.1.242, Claude Code waited the full `API_TIMEOUT_MS` request timeout, 10 minutes by default, before failing such a request. Before v2.1.261, the retry waited the same deadline as the first attempt, and the `No response from API` message showed no durations.